# Worked Example: Starting a Claude Managed Agents Session in Go with a Vault, a Pinned Version and Async Tools

Suppose an agent for Claude Managed Agents (beta) already exists and declares a GitHub MCP (Model Context Protocol) server by name and URL. An environment exists too, along with a vault, the store that holds credentials for that server's URL. The task is to open a session with the Go SDK that runs a known version of the agent, carries those credentials, and has async tools enabled.

```go
session, err := client.Beta.Sessions.New(ctx, anthropic.BetaSessionNewParams{
    Agent: anthropic.BetaSessionNewParamsAgentUnion{
        OfBetaManagedAgentsAgent: &anthropic.BetaManagedAgentsAgentParams{
            ID:      agent.ID,
            Version: anthropic.Int(agent.Version),
        },
    },
    EnvironmentID: environment.ID,
    VaultIDs:      []string{vault.ID},
    AsyncTools: anthropic.BetaManagedAgentsSessionAsyncToolsParamsUnion{
        OfEnabled: &anthropic.BetaManagedAgentsSessionAsyncToolsEnabledParams{},
    },
})
if err != nil {
    panic(err)
}
```

Reading the fields in order:

- `Agent` uses the typed `OfBetaManagedAgentsAgent` variant, which carries both an ID and a version and so fixes the session to that version. Go SDK 2.16.0 and earlier call this field `OfBetaManagedAgentsAgents`.
- `EnvironmentID` identifies the environment created beforehand.
- `VaultIDs` supplies the MCP credentials. To attach further vaults, add their IDs to the slice.
- `AsyncTools` turns async tools on. The `OfEnabled` variant points to an empty struct, so nothing needs filling in.

The example reflects how the platform splits MCP setup: the unauthenticated server declaration stays on the agent, and the vaults arrive with the session.